# How to rebuild an Office agents session on Amazon Bedrock, Google Vertex AI or a gateway

These steps apply to direct provider deployments of Office agents, Claude's add-in for Excel, Word, PowerPoint and Outlook, where the add-in authenticates against your own model provider rather than Claude.ai. They assume that the add-in already sends spans (timestamped trace records) to your custom OpenTelemetry collector.

1. **Isolate the session.** Filter the spans on one `session.id` value. What remains is one continuous add-in session.
2. **Identify the file.** Read `document.url` to learn which file was being worked on.
3. **Find the person.** Match the session against your identity provider's logs. Three kinds of log serve this purpose: Entra sign-in events, gateway access logs, and your bootstrap endpoint's request log.
4. **Order the turns.** Sort the `agent.query` spans by timestamp. Each one represents a single user turn.
5. **Read the audit trail.** Take the prompt from `user.message`, then go through the turn's `agent.tool_execution` spans, one per tool call.

| Attribute | What it tells you |
| --- | --- |
| `user.message` | The user's prompt |
| `tool.input` | What the tool call attempted |
| `tool.output` | The result of the call |
| `tool.accept_decision` | `manual`, `auto_accept` or `deferred` |

A value of `manual` means that the user approved that specific action, `auto_accept` means that the user had previously granted standing approval, and `deferred` means that the action was queued for later review.

Steps 4 and 5 are the same procedure used for Claude.ai deployments once the user is known. Both `tool.input` and `tool.output` hold only the first 4000 characters, and `tool.output_chars` gives the full output length so that you can detect truncation.